**Q: Trackers and reports from Claude look kind of generic. Fixable?**

Yes, by asking for specific design choices. Claude can fall back on certain default fonts, colors and styles in the outputs it creates, such as an Excel status tracker in Claude.ai. For a more distinctive look, describe what you want and what to avoid. Two requests you can use:

```
Choose a color scheme that's unique and aesthetically beautiful—avoid standard blues and grays
```

```
Select typography that feels modern and confident, not generic corporate.
```

The more specific the request is about color and type, the better the design Claude produces.